On Monday morning, the dashboard for a property-listing tagger shows that input tokens per listing have jumped. Nobody edited the prompt, and the listings are no longer than before. The one change over the weekend was the model: Claude Haiku 5.5 replaced Claude Haiku 4.5. The developer suspects a bug that duplicates text.

The likelier cause is how the text is counted. Claude Haiku 5.5 splits text into tokens with a newer tokenizer, the one that Claude 4.7 and later models also use. Like every model on that tokenizer, it turns the same input into approximately 30 percent more tokens than Claude Haiku 4.5 does. A listing prompt that measured 1,000 tokens before would land somewhere near 1,300.

The 30 percent figure is approximate, because the real increase varies with the content. To learn the actual figure for listings, the developer should recount real prompts on Claude Haiku 5.5.